**Screening one public company for investment with Claude**

When an investment committee needs a short write-up on a candidate stock, or an analyst wants to document an initial screen, Claude can build the document entirely from publicly available data. The figures come in through integrations such as Daloopa and S&P Global, whose providers may require a separate subscription or API key. The limiting condition is data coverage: the target can be any public company for which enough data exists. This process of retrieving, analyzing and writing up is Claude's single-company investment memo workflow.